**InvokeModel reads Claude betas from the body**

InvokeModel, an Amazon Bedrock API, looks for Claude beta names in the request body and not in a header. A beta name identifies an experimental feature, and each one is a separate element of the `anthropic_beta` array:

```json
"anthropic_beta": ["feature1", "feature2"]
```

The other Bedrock route behaves differently. Claude in Amazon Bedrock, which uses `bedrock-mantle` endpoints, takes beta names in the `anthropic-beta` header.